An IT administrator at an architecture firm on Claude Enterprise tries to give one plugin to the interiors team alone. The picker is empty except for the message **No groups in this organization.**

The message means the organization has no user groups yet. Plugin availability by group uses the groups listed at **Organization settings > Groups**, and groups get there in one of two ways. They can sync from the firm's identity provider through SCIM, or someone can add one on that page with **Add group**.

If the firm already keeps an interiors team in its identity provider, syncing through SCIM brings it in. Otherwise the administrator adds it with **Add group**. Once the group is listed, he returns to the plugin's row on the **Inventory** tab or **Plugins** page, selects **Group access…** from its menu, and chooses the group and its availability.